A finance associate at a validator company has one wallet that receives both staking income and ordinary transfers of the same asset. She wants to summarize only the staking income.

A TRES Finance rollup rule, which merges repetitive sub-transactions into one daily or monthly entry, has an optional `subtxType` field for this kind of narrowing. Its value is a `FinancialAction` enum, such as `REWARD`, `NATIVE_TRANSFER` or `TOKEN_TRANSFER`, or null. Setting `subtxType: REWARD` narrows her rule to sub-transactions of the reward type.

The tres-rollup-rules skill in the TRES Finance plugin for Claude Code treats `subtxType` as optional and says not to add it reflexively. An optional filter belongs on a rule only when it sharpens a mixed group like hers. For gas/fee rollups the field is left null, and those rules use `fees: ONLY` instead, which selects both GAS and FEE sub-transactions.